# Questions and answers: OpenTelemetry access across Claude platforms

**Where is OpenTelemetry export available?**
It is offered on the Claude API, on Claude Platform on AWS, and on Claude Models on Google Cloud (Anthropic managed). Its status is stable on all three.

**What has to be configured?**
You add a destination. It holds your observability platform's OTLP endpoint and tells the Claude API how to authenticate there, with credentials such as an API key.

**Who can manage destinations in a Claude Console organization?**
Adding and changing them takes the admin role. The developer role can view them.

**How does an AWS customer reach the Console?**
On Claude Platform on AWS, you sign in to the Console by way of the AWS Console.

**Which Google Cloud role is needed?**
On Claude Models on Google Cloud (Anthropic managed), your IAM role determines your access. With `roles/claude.admin`, you can open the Console and add or change destinations. With `roles/claude.user`, you can view destinations through the API.

**A Google Cloud engineer holds `roles/claude.user` and wants to point traces at a new endpoint. Is that role enough?**
It grants viewing through the API. Adding or changing the destination is a task for someone with `roles/claude.admin`.

**Once in the Console, where does an admin go?**
The organization's OpenTelemetry settings page is at https://platform.claude.com/settings/opentelemetry. The admin clicks **Add destination**, fills in the fields, and clicks **Add destination** once more to save. The **Name** field can be skipped.